**Amazon Bedrock, Messages API, on-demand compaction. Model list?**

Eleven models are listed, all in beta:

- Claude Haiku 5.5
- Claude Sonnet 5 and 5.5
- Claude Opus 4.7, 4.8, 5 and 5.5
- Claude Fable 5 and 5.1
- Claude Mythos 5 and 5.1

On-demand compaction is the feature where your application sends the `compaction` parameter, with the `compact-2026-09-04` beta, and Claude returns a summary block in place of a reply.

Several models supported on the Claude API are absent here: Claude Sonnet 4.6 and 5.6, Claude Opus 4.6 and 5.6, Claude Fable 5.2, Claude Mythos 5.2 and Claude Mythos Preview. Amazon Bedrock (bedrock-runtime), reached through the InvokeModel API, has a separate list.